An engineer supporting a finance team is reviewing a 400-row upload of wallet names and wants to know how overwrites are detected before anything changes in TRES Finance.

For imports of 50 or more rows, the `tres-import-contacts` skill in the TRES Finance plugin for Claude Code fetches the current address book with this GraphQL query:

```graphql
query AddressBook($limit: Int, $offset: Int) {
  customAccountNameLabel(limit: $limit, offset: $offset) {
    results {
      originalIdentifier
      labelValue
      tags
    }
    totalCount
  }
}
```

Claude is told to paginate through all results 500 at a time and build a lookup dictionary keyed by `originalIdentifier.lower()`. Comparing the import list against it yields two groups: new contacts, whose addresses are not in the address book, and updates, which already exist but will get a new name or tags. The breakdown is presented before proceeding. If there are updates, it includes a few old name → new name examples for the user to sanity-check.